A Bundle target in the Claude Tag API records one Bundle attached to one Slack channel or Slack workspace. Most unsupported attachments, like those to a project or to an Enterprise Grid as a whole, have no such record. As a result, the list of a Bundle's targets might leave them out and isn't a full inventory of where the Bundle is attached. The Claude Tag API is a beta that only Claude Enterprise organizations can use.